**Slash commands and output styles: client-side on Managed Agents**

Slash commands and output styles are Claude Agent SDK features that your client takes over after a migration to Claude Managed Agents (beta). A session communicates through events, which gives the client two points at which to apply them: before it sends a `user.message` event to the session, or after it receives an `agent.message` event from the agent. This shift is part of the tradeoff for having Anthropic run the agent loop.